A developer whose application is written in Ruby and who wants it to call the Claude API can do so through Anthropic's SDK for that language. With it, Ruby code builds a client object, passes a model and a list of messages, and reads Claude's reply from the object that comes back. This library is the Anthropic SDK for Ruby, installed as the gem `anthropic` on Ruby 3.2.0 or newer.